**Read-only refusals as tool errors**

A read-only refusal is the tool error returned by `write` or `edit` when an agent tries to change something under the directory of a memory store attached with `access: "read_only"`. In self-hosted sandboxes for Claude Managed Agents (beta), these refusals are the only memory errors that reach the agent. Other memory trouble stays out of its view: a sync conflict, for instance, produces a warning in the worker's log while the agent's call succeeds.